**Q: We mark a project as deleted whenever the Compliance API gives us a project-not-found 404. That's a safe inference, right?**

No, that rule can mislabel live projects. The Compliance API doesn't return every project in the new projects experience, so a project that still exists can produce the same 404 `not_found_error`. This applies to both messages: `No project is found with the provided id.` and the delete endpoint's `No project found with provided id, or it has already been deleted.`

Treat the 404 as "this API did not find the project" and look for further evidence before recording a deletion. The Activity Feed, which holds activity records such as `claude_project_created` and `claude_project_deleted`, is the place to reconcile the ID.